The Unify plugin for Claude, a sales prospecting plugin in the Claude marketplace, lists nine tools named for objects, object attributes and attribute options. Each of those three levels has a create, a get and a delete tool, as the tool names on Unify's listing show:

```
create_object
get_object
delete_object
create_object_attribute
get_object_attribute
delete_object_attribute
create_object_attribute_option
get_object_attribute_option
delete_object_attribute_option
```